# Worked example: a user who has run out of usage in Claude for Government

Dana, who has the User role, reports that Claude is refusing her requests. Marcus is an Owner of their Claude for Government organization and opens her card on the **Users** page.

**Diagnosis.** Each seat tier, the assignment that governs a person's models and usage, sets two spend limits per user: one over 5 hours and one over 7 days. Reaching either stops further requests until that limit resets. Dana's **Usage** bars show the 7-day limit used up, and hovering over them tells Marcus when it resets.

**Option 1: promote her to Owner.** This would not help. A role affects only what someone can do in the admin portal, not model access or usage.

**Option 2: move her to another seat tier.** The change would apply on her very next request, but her usage counters would carry over and be compared with the new tier's limit. She would also immediately lose any model that the new tier does not allow.

**Option 3: reset her limits.** **Reset usage limits**, in the **…** menu on her card, wipes what she has used of both the 5-hour and the 7-day limit. Two conditions apply. The **Let organizations manage their own seat tiers** setting, which a tenant administrator can change, must be on, or the action does not appear. Dana also must not be on an Anthropic-managed tier, since limits on those tiers can't be reset.

**Outcome.** The setting is on and Dana's tier is not Anthropic-managed, so Marcus resets her limits and she resumes work at once. Her earlier usage remains visible on the Analytics page.